**Q: This one has us puzzled. Our Claude API requests read nearly all their input from the cache, and the organization's limit has plenty of room, yet requests in one workspace get rejected. What could cause that?**

Check whether that workspace has a rate limit of type `input_tokens_per_minute`. That type counts every input token, cache reads included. On current models the organization's input-token limit usually has the type `input_tokens_per_minute_cache_aware`, which does not count cache reads.

A workspace limit applies alongside the organization's limit, not in place of it. Because cache reads count toward an `input_tokens_per_minute` limit, it can reject requests that read mostly from the cache while the organization's limit still has room. This call lists the workspace's rate limits:

```
GET /v1/organizations/workspaces/{workspace_id}/rate_limits
```